`zoomCampaignSdk:ready` is the event on which an Android app hosting Zoom Virtual Agent in a WebView should inject its bridge script, according to the Zoom plugin's virtual-agent skill. That injection is step four of the skill's Android WebView lifecycle. Step three is a separate injection with its own timing: the user context config goes in before page interaction.